The model menu in Claude sits next to the send button. It is the place to change both the model and the effort level for a conversation. Someone drafting an investment memo, for example, would open this menu to raise the effort level when the memo falls short, and would return to it to select a more capable model if the higher effort level is not enough.